A collaborative screenwriting tool assembles its Claude requests from a varying number of pieces: series notes, character sheets, scene drafts. To have that material reused between calls, the developer wrote a PHP helper that finds the final piece and edits a marker into it. The helper breaks whenever the request layout changes.

Prompt caching has a built-in answer. The marker is `cacheControl`, which can be placed by hand on a block:

```php
['type' => 'text', 'text' => $seriesNotes, 'cacheControl' => ['type' => 'ephemeral']]
```

The Anthropic PHP SDK also accepts `cacheControl:` as a top-level argument of `$client->messages->create(...)`, alongside `model:` and `messages:`. Given there, the marker is placed automatically on the last cacheable block, which is the job the helper was doing. The developer can confirm the result through `cacheCreationInputTokens` and `cacheReadInputTokens` on `$message->usage`.